Chain 5 of the claude-for-manufacturing plugin, supplier escape to alternate source, has an escape-to-RFQ (request for quote) window. That window opens at the time containment first put parts at or past a customer, not at the time the defect was found (`found_at`). The nonconformance report (NCR) contract stores the opening time as `escape_detected_at`. The timestamp and the `affected_customers` list are both mandatory whenever containment shows parts at or beyond a customer, the condition flagged by `escape_occurred`.